An API maintainer has told Claude Code, in `CLAUDE.md`, never to edit the generated client in `src/gen/`. Claude still touched it last week, so he rewrote the line in capitals and put IMPORTANT in front. That probably won't fix it.

When Claude keeps ignoring a line that is in `CLAUDE.md`, there are two likely causes. The file, which Claude Code loads into every session, may have grown long enough that the line gets lost, and the remedy is cutting it down. Or the line is a rule that can't have exceptions, in which case it belongs in a hook, an instruction that he configures and that Claude Code applies itself. However strongly a `CLAUDE.md` line is worded, following it on a given turn is Claude's call. His file is short and his rule allows no exceptions, so he moves it to a hook.